A review posted by the automated workflow in anthropics/claude-cookbooks leads with the verdict and a short overview: under a "PR Review" heading sit a Recommendation of APPROVE, REQUEST_CHANGES or COMMENT and a 1-2 sentence Summary. The rest goes into two collapsible `<details>` blocks, labeled as follows:

```markdown
<summary>Actionable Feedback (N items)</summary>
<summary>Detailed Review</summary>
```

This layout is the review body template given in the `review-pr-ci` command.